**Q: Hi! I gave tau2's `--save-to` a full folder path and my results ended up buried in a duplicated directory tree. What did I do wrong?**

`--save-to <name>` takes a slug, which is a short name, and not a path. tau2 always writes to `data/simulations/<name>/results.json`, so including that prefix yourself double-nests the output.

```
# correct
--save-to sonnet_ton_ehigh_tr0

# double-nests
--save-to data/simulations/sonnet_ton_ehigh_tr0
```

The eval-audit-and-sweep skill from the Picking the Right Model workshop warns about this in its tau2-bench reference. It also chooses slugs that encode the model, thinking setting, effort and trial, as the example above does, so that reruns of the sweep can skip the cells, or configurations, that are already complete.